**`/v1/messages/count_tokens` as the first place a preserved-thinking 400 appears**

`/v1/messages/count_tokens` is where some Claude API applications first meet a preserved-thinking failure. Models with preserved thinking, including Claude Mythos 5.2 and Sonnet 5.5+, bind each `thinking` block to the system prompt, tools and messages before it. When earlier content has been rewritten and the request runs in `error` mode, the API answers with a 400 saying the block is bound to a different conversation. The count endpoint runs that check too, so a harness that counts tokens before each request gets the 400 there, ahead of its `/v1/messages` call.